**Runbook: narrowing web access on a live Claude Managed Agents session**

Use this procedure when a research agent keeps pulling from low-quality sites and its web tools should be restricted without starting over. `sessions.update()` can change `agent.tools` and `agent.mcp_servers` on an existing session, and that covers permission policies and per-tool web settings such as `allowed_domains` and `blocked_domains`.

1. **Check the status.** The update requires an `idle` session, meaning that the agent has stopped and awaits input.
2. **Interrupt a `running` session, after weighing the cost.** With async tools, `running` may mean only that the agent is waiting for a call. Interrupting ends that work.
3. **`GET` the session.** Start from its current tools array. The arrays sent in an update replace the existing ones in full, so nothing is merged on your behalf.
4. **Edit the array.** Change the domain lists and leave the other entries in place. Keep the toolset's `default_config` and `configs`, plus the `permission_policy` of every custom tool. Dropping them reverts the policy to `always_allow` and turns the web tools back on, which matters if one of them had been disabled.
5. **`POST` the result back.** The new domain lists hold for the remainder of the session.

Steps 3 to 5 are also how a single tool is appended: fetch the session, add the entry to its tools array, and send the whole array.